A pharmacist reviewing a medication request for a commercial plan member sees that the automated review found a matching coverage policy. He is unsure whether that policy is his own company's rule.

It may not be, and the prior-auth skill in Anthropic's anthropics/healthcare repository tells Claude to say so. The skill searches coverage policies through the CMS Coverage MCP Connector, which finds LCDs/NCDs, the Medicare coverage policies applicable to a service. After that search, Claude is instructed to display this limitation notice along with the policy it found:

> "Note: Coverage policies are sourced from Medicare LCDs/NCDs. If this review is for a commercial or Medicare Advantage plan, payer-specific policies may differ."

The notice applies to the pharmacist's case because the plan is commercial, and it would apply equally to a Medicare Advantage review.